**Parent key limits on `group_by[]=claude_project_id`**

With a parent organization's key, `group_by[]=claude_project_id` supports only the simplest of the project grouping combinations in the Claude Platform Usage and Cost Analytics API (beta header `analytics-usage-cost-2026-08-24`). The request can't group by another dimension such as `model`, `time_bucket_width` must be `1d` or left unset, and the range can cover at most 31 days. `cost_type` and `token_type` don't count as another dimension. Setting `time_bucket_width` makes `ending_at` required. Breaking a limit returns `400`, and every organization read must also have access to project tags.